Priya maintains a Model Context Protocol (MCP) server that books meeting rooms. She wants users to tick any of "Projector", "Whiteboard" and "Speakerphone", and those words already read well on screen.

An untitled multi-select enum suits her elicitation request (a request for user input shown by the client). SEP-1330, created 2025-08-11, defines it in TypeScript:

```typescript
export type UntitledMultiSelectEnumSchema = {
  type: "array";
  title?: string;
  description?: string;
  minItems?: number;
  maxItems?: number;
  items: {
    type: "string";
    enum: string[];
  };
};
```

Only `type` and `items` are required. Priya puts her three words in `items.enum` as plain strings, with no separate display title per value. The optional `title` and `description` label the field as a whole. Because SEP-1330 is a Final proposal kept as a historical record, the current MCP specification decides the requirements.